**Recognizing a retried control message in MCP webhook delivery**

A webhook receiver may see the same control message more than once when the server retries it, and it needs a way to drop the duplicate. In the MCP Events extension (SEP-3415, Final, created 2026-10-05), `gap`, `terminated` and `verification` messages are signed just as events are and arrive with the Standard Webhooks headers and `X-MCP-Subscription-Id`. The value that supports deduplication is a per-message identifier built from the envelope type and a random part, `msg_<type>_<random>`, sent in the `webhook-id` header.